Mei-Ling administers several Google projects tied to her architecture firm's Anthropic organization. She wants a Go script that reads the data settings of one project and changes them, and she isn't sure how to identify the project.

The Anthropic Go SDK exposes a Google project's data controls through the beta service `client.Beta.Organization.Providers.Google.Projects.DataControls`. `Get` reads them with GET, and `Update` changes them with POST, both on /v1/organizations/providers/google/projects/{project_number}/data_controls. The project is identified by its project number, passed as a string.

```go
var query anthropic.BetaOrganizationProviderGoogleProjectDataControlGetParams
current, err := client.Beta.Organization.Providers.Google.Projects.DataControls.Get(ctx, projectNumber, query)

var params anthropic.BetaOrganizationProviderGoogleProjectDataControlUpdateParams // fill in
updated, err := client.Beta.Organization.Providers.Google.Projects.DataControls.Update(ctx, projectNumber, params)
```

Both calls return `*anthropic.BetaGoogleManagedProjectDataControls` and an `error`, so Mei-Ling can print `current` and `updated` with the same function. `client` is the SDK client and `ctx` is a `context.Context`.